Partway through an experiment-planning chat, a chemist using a lab notebook product switches on a connector to an instrument-booking server. Only her conversation should get it; the lab's other users keep the standard setup.

UpdateSession in Claude Managed Agents (beta) fits, because a change to `agent.mcp_servers` or `agent.tools` sent to `POST /v1/sessions/{session_id}` is a session-local override. It applies to that one session and is separate from the agent, the saved configuration from which sessions are created.

One precondition applies: the session must be `idle`. The product should therefore hold the connector change until the session reaches that state, then send it with `anthropic-beta: managed-agents-2026-04-01` or through `client.beta.sessions.update` in Python or TypeScript. If the lab later wants the server in the saved configuration itself, that edit belongs to UpdateAgent, `POST /v1/agents/{agent_id}`.